**We're adding "branch from here" and "continue in a new chat" buttons to an app on Claude Opus 5.5. I'd love both to bring Claude's reasoning along. Is that possible?**

It works for the branch, under one condition, and not for the new chat. Opus 5.5 has preserved thinking, so the Claude API accepts a thinking block only with the history that produced it. A branch that replays the history unchanged up to the fork keeps its thinking. Reasoning cannot be carried into a new conversation in any other way. For "continue in a new chat", summarize the old conversation and start from that summary, without copying thinking blocks across. A block from another conversation fails the check as `kind=unrelated` / `pattern=foreign_prefix`.